**What does the Python look like for starting a Claude Managed Agents session with the prompt already included? I have my agent ID and environment ID.**

Those two IDs are the required arguments. The prompt goes in `initial_events`, a list of events processed at creation, as a `user.message` event whose `content` holds a text block:

```python
session = client.beta.sessions.create(
    agent=AGENT_ID,
    environment_id=ENVIRONMENT_ID,
    initial_events=[
        {"type": "user.message", "content": [{"type": "text", "text": "Review the auth module."}]},
    ],
)
```

The method lives under the Python SDK's `client.beta` namespace. This single call creates the session and delivers its first message, so no separate send is needed. Because the list is non-empty, the session is created in the `running` status. Passing the agent ID as a plain string uses that agent's latest version.